While repairing how her eval script saves conversations from a trivia-game host built on Claude, a developer rebuilds the whole HTML report after each edit, then clicks around to see whether the transcripts look right. She wants a more direct test of the file format.

The full report builder in the claude-api skill's `/claude-api build-eval` workflow has a flag for this:

```bash
build-report.mjs <flow> --check
```

Here `<flow>` is the eval being checked. With `--check`, `build-report.mjs` runs the trace lint, a check on the saved conversation traces, without rendering the report. It helps when the viewer's Transcripts tab has shown one giant blob, missing turns, or literal tool-call JSON, all signs of a trace writer emitting the wrong format. Once the writer is fixed, she rebuilds normally to produce `report.html`.